**`--no-sandbox` for `claude-security` on Windows**

`--no-sandbox` is the flag that lets `claude-security`, the Claude Security plugin's shell scanner for Claude Code, run on Windows; without it, the command stops. The flag takes the place of `--provider` and `--model-base-url`:

```bash
claude-security --no-sandbox --changes
```

With this flag the scan runs in Claude Code's auto mode with your user's access. On macOS and WSL 2 the command isn't supported at all, so scan in a Claude Code session there.